A data analyst at a furniture retailer uses Claude through Amazon Bedrock to write product descriptions. His prompt is one long paragraph that mixes instructions, catalog text and afterthoughts, and he keeps adding sentences in the hope of getting the style he wants.

For help with writing the prompt itself, the Claude Academy course Claude with Amazon Bedrock has a section named "Prompt engineering". After an opening lesson of the same name, it offers four lessons: Being clear and direct, Being specific, Structure with XML tags and Providing examples. The XML tags lesson suits his tangled paragraph, since it is about giving a prompt structure, and Providing examples fits his wish to show the style he has in mind. The section follows Prompt evaluations and finishes with a quiz on prompt engineering.